When Claude Code launches an MCP server on your own computer at each session, and nobody else has access to it, the two are exchanging messages over standard input and output. MCP calls this the stdio transport. A server written with the MCP Python SDK gets this behavior by default: calling `mcp.run()` without a `transport` argument selects stdio. Using HTTP instead requires naming that transport, as in `mcp.run(transport="streamable-http")`.